A park ranger brought all his old chats from Claude for Government Web into Claude Desktop, and now finds the sidebar crowded. He has started deleting them one at a time.

Claude Desktop can remove a whole import at once. Open **Settings**, then the **Import & export** page. Under **Import history**, click **Remove** next to a single import, or **Remove all** to remove every import listed. Before you confirm, the dialog shows how many conversations and projects it will delete.

The ranger should first think about the trail-survey chat he kept working in after the import. Removing an import also deletes any imported conversation you have continued since, including the new messages, and you cannot undo it.